**Working directory, path rules and skills in one object**

Before a self-hosted worker can run a tool for a Claude Managed Agents (beta) session, it has to know which directory to work in and which paths the file tools may use. The session's skills may also need downloading. The Python, TypeScript and Go SDKs gather these duties in a single execution context. The path rules guard only the file tools and leave `bash` free, so they are not a sandbox. That context is named `AgentToolContext`.